Embedding models, such as those from Voyage AI by MongoDB, turn information into vector representations. In a Claude support chatbot that uses Retrieval Augmented Generation (RAG), those vectors let the application retrieve material dynamically according to the query at hand. The prompt then carries the relevant information and omits the rest of the possible context, which makes for a more scalable and responsive system.